Where should protected health information (PHI) go when Claude's tool arguments are being validated against a schema? It goes in the conversation itself, that is, in prompts and responses, which HIPAA safeguards cover. The tool's `input_schema` stays free of it, since cached schemas are not protected in the same way. This division between messages and schema applies to Claude API requests with strict tool use, where a tool definition includes `strict: true`.